**`BetaMCPToolParam`**

`BetaMCPToolParam` describes one entry in the pinned `tools` array of an `mcp_toolset` in the Claude beta Messages API, the array that fixes an MCP server's tool listing. The `name` field is the tool's name just as the MCP server lists it, with no server-name prefix. The `input_schema` field is the server's schema for the tool, reproduced verbatim. A `description` may be included but is optional.

```json
{
  "name": "lookup_item",
  "input_schema": {"type": "object"},
  "description": "Look up an item by its code"
}
```